The value `context-management-2025-06-27` is a beta header on Claude Platform, and it is the one required for clearing old tool results or earlier thinking blocks from a conversation on the server side. The feature it unlocks is context editing. No model is exempt from the beta status: whether a request targets `claude-opus-5-6`, `claude-sonnet-4-6` or another supported model, context editing is in beta and needs that header.